# Questions and Answers: Tool-Related Types in the Claude API Beta Messages Reference

**What describes the input that a tool accepts?**
`BetaResponseToolInputSchema` does. It is a JSON schema, linked to draft 2020-12, and it defines the shape of the `input` that the tool accepts and that the model will produce.

**Which fields does that schema object have?**
It has `type: "object"`, an optional `properties` map and an optional `required` array of strings. Both optional fields may also be null. An illustrative schema for a tool taking one mandatory string:

```json
{
  "type": "object",
  "properties": {"city": {"type": "string"}},
  "required": ["city"]
}
```

**What can be set in the tool configuration for an MCP server?**
`BetaRequestMCPServerToolConfiguration` has two fields, both optional and both nullable. `allowed_tools` is an array of strings, and `enabled` is a boolean. With an invented tool name, the object looks like this:

```json
{"allowed_tools": ["lookup_city"], "enabled": true}
```

**Which content block delta carries JSON?**
`BetaInputJSONDelta`, whose `type` is `"input_json_delta"`, holds a string in its `partial_json` field.

**How does that delta differ from the text and citation deltas?**
Both the `type` value and the payload field differ. `BetaTextDelta` is marked `"text_delta"` and holds a `text` string. `BetaCitationsDelta` is marked `"citations_delta"` and holds a `citation`, which is one of five citation types, including `BetaCitationCharLocation`, `BetaCitationPageLocation` and `BetaCitationContentBlockLocation`.